**Q: I added `compaction` to my count_tokens call expecting to see the size after summarizing, but the count reflects my whole conversation. Is that a bug?**

That is the intended behavior. The Claude API's beta `POST /v1/messages/count_tokens` endpoint accepts the `compaction` parameter and ignores it. The count that it returns is for the conversation in `messages` exactly as you sent it, with no summary applied.

Summarizing happens when `compaction` is set on `POST /v1/messages`, where the response holds only a `compaction` block (`stop_reason` `"compaction"`). Later requests send that block first in `messages`, in place of the messages it summarizes. The counting endpoint does not preview the size of a summary for you.